**Q: We log token consumption per call. Which fields in a Claude Messages API response carry the counts, including caching and thinking?**

Read the `usage` object returned by `POST /v1/messages`. Four counts sit directly on it: `input_tokens`, `output_tokens`, `cache_creation_input_tokens` and `cache_read_input_tokens`. Two nested objects add detail. `cache_creation` contains `ephemeral_1h_input_tokens` and `ephemeral_5m_input_tokens`, and `output_tokens_details` contains `thinking_tokens`. This excerpt of Anthropic's example response shows only the token fields:

```json
"usage": {
  "cache_creation": {
    "ephemeral_1h_input_tokens": 0,
    "ephemeral_5m_input_tokens": 0
  },
  "cache_creation_input_tokens": 2051,
  "cache_read_input_tokens": 2051,
  "input_tokens": 2095,
  "output_tokens": 503,
  "output_tokens_details": {
    "thinking_tokens": 0
  }
}
```

When you set alerts, remember that `max_tokens` limits each call to the requested model. A request using server tools can call the model more than once, so `usage.output_tokens` can exceed `max_tokens`.